Resumable Messages is a beta feature of the Claude API, and its beta header is `resumption-2026-10-08`. As a beta feature, it is provided under the agreement that the customer has with Anthropic, for example the Commercial Terms of Service. The Beta Services section of Anthropic's Service Specific Terms also governs its use.